**The scan snapshot has both `assessment` and `combined_assessment`. What's the difference, and I assume `unknown` is milder than `warn`?**

`unknown` is the stricter of the two. The order from least to most strict is pass, warn, unknown, fail.

Both fields sit in the `scan` object of a `claude_plugin_security_scan_override_updated` activity, returned by the Claude Compliance API at `GET /v1/compliance/activities`. That object is a snapshot of the security scan in effect for the plugin version. `assessment` is the Anthropic security scan's own verdict. `combined_assessment` is the scan's overall verdict, and it is never less strict than `assessment`, so an `assessment` of `warn` cannot be paired with a `combined_assessment` of `pass`.

Each field takes `fail`, `pass`, `unknown`, `unspecified` or `warn`.